An engineer at a language school is about to launch browser-based Zoom lessons. Students use many different browsers, and she wants the standard production setup that makes virtual backgrounds and HD sending available.

Both features require SharedArrayBuffer, a web API that enables shared memory in JavaScript and depends on cross-origin isolation. The method that the Zoom plugin in Anthropic's knowledge-work-plugins repository recommends for the Meeting SDK Web is to add two headers to all responses from the server:

```
Cross-Origin-Opener-Policy: same-origin
Cross-Origin-Embedder-Policy: require-corp
```

The plugin's reference describes this as the industry standard and says it works across all browsers, which suits her mixed audience. It also gives a warning: these headers may break third-party iframes or content that lack CORS headers. If the lesson page embeds outside material, she should check that it still loads after the change.